"Whichever model you choose, these calls qualify for no retention at all." That line sits in a draft tutorial by a hobbyist who built a haiku generator on Claude and is now blogging about it. A friend reading the draft asks whether the claim is really that broad.

It is too broad. The generator sends ordinary prompts through the Messages API at `/v1/messages`, and standard API calls for generating Claude responses are eligible for zero data retention, abbreviated ZDR. The status carries a qualifier, though: restrictions apply to Covered Models, a category of models that Anthropic designates by that name. Availability and ZDR are separate matters. Every model can be called through the Messages API, yet ZDR eligibility is restricted for some of them.

An accurate replacement reads: "Standard Messages API calls are eligible for zero data retention, with restrictions for Covered Models."